**Worked example: following the sentence buffer through one Claude reply**

In the Claude Cookbook notebook "Low latency voice assistant with ElevenLabs" (published November 24, 2025), `claude-haiku-5-5` answered the transcribed greeting "Hello, Claude." with "Hello! It's nice to meet you. How can I help you today?" The Python code accumulates streamed text in `sentence_buffer` and runs this logic after each piece:

```python
sentence_pattern = re.compile(r"[.!?]+")

if sentence_pattern.search(sentence_buffer):
    sentences = sentence_pattern.split(sentence_buffer)
    for i in range(len(sentences) - 1):
        complete_sentence = sentences[i].strip()
        # a non-empty sentence goes to ElevenLabs text-to-speech here
    sentence_buffer = sentences[-1]
```

Suppose, for illustration, that the buffer holds `Hello! It's nice`. The split yields `Hello` and ` It's nice`. The loop stops one element short of the end, so only `Hello` is sent to ElevenLabs text-to-speech (TTS). The assignment `sentence_buffer = sentences[-1]` carries ` It's nice` forward, since that fragment is unfinished. When ` to meet you.` arrives, the split produces the full second sentence and an empty final element. The sentence is spoken and the buffer starts over empty.

To time the pattern, the notebook records `start_time` just before the Claude request and `first_audio_time` when the first audio chunk is received. Its sample run, at `effort: "low"` with `eleven_turbo_v2_5` as the TTS model, printed:

```
Time to first audio: 1.48 seconds
```

Each TTS request in this trace carries a single sentence, which makes the joined audio sound disconnected. The ElevenLabs WebSocket API removes that problem and the buffer with it. Text such as ` It's nice` goes directly to the TTS engine as soon as Claude emits it, with no wait for punctuation.